**Q: When a user aborts a Messages API call midway, our Anthropic SDK span shows fewer tokens than the server span under it, and sometimes no token attributes at all. Bug?**

Not a bug. The SDK's OpenTelemetry span records the token counts that the response reports. For a failed or canceled request, those counts can be lower than the ones on the Claude API's span, or they can be absent altogether.

The API spans work differently: they keep their counts even when the application cancels the request, and they can include tokens that aren't billed. A mismatch between the two sources on a canceled or failed Messages API request is therefore expected.